**Bedrock ZDR access request: per region or per account? Console or CLI?**

Per account. You request access to zero data retention (ZDR) for end customers a single time for each AWS account, with no repeat in every region. Time the request for when the admin who can accept Anthropic's terms is ready.

The Amazon Bedrock console is one way to do it. Switch to the AWS CLI in any of these cases:

- The admin is a different person from you. The CLI route produces a link that you can send them.
- The console doesn't show the program or won't let you request access.
- You have many AWS accounts to set up.